**Q: Weird one: my lite report lists fewer cases for v4 than for v3, and v4's score looks fantastic. Did I lose data?**

Most likely the report was built while v4's eval runner was still appending results. In the claude-api skill's `/claude-api hillclimb` loop, a build at that moment scores the variant on only the cases that have landed so far.

The lite builder, `build-report-lite.mjs`, signals this only through the lower case count you noticed. The full viewer, `build-report.mjs`, is more explicit and badges the row as a partial `N/M cases` run. Don't publish either version, since a partial read can show a sign that flips when the batch finishes. Let the runner exit, then rebuild the report and read v4's score again.